Two of the six version pins in Anthropic's mcp-server-dev plugin concern Cloudflare: the template path `cloudflare/ai/demos/remote-mcp-authless`, and the `agents` SDK together with its `McpAgent` API. Each was last verified in 2026-03, and both are among the claims to check first when the `build-mcp-server` skill is updated. The file that states them is the skill's `deploy-cloudflare-workers.md` reference.